**How much will the first answer speed up?**

Rachel, a product manager for an earnings-analysis tool, has a proposal on her desk: send the long background prompt ahead of time so an analyst's opening question starts sooner. She wants a number before approving it.

The technique is pre-warming the Claude API prompt cache, done by sending the shared start of the prompt with an explicit cache breakpoint on its last block and `max_tokens: 0`. In a Claude Cookbook test (November 2, 2026) on Haiku 5.5 at low effort, pre-warming cut the first answer's wait from 1.0 to 0.8 seconds on a 146,000-token prompt (median of five runs).

The saving grows with prompt length, because a cold read takes longer the more tokens it has to process. A shorter prompt would gain less. Latency also shifts with service conditions, so her team should time its own prompt.